**Breakout room and phone errors compared (Zoom Windows Meeting SDK)**

Two small error families in the Zoom Windows Meeting SDK use overlapping numbers. Breakout room (BO) errors start with `BOControllerError_`, and phone errors start with `PhoneFailedReason_`. The table follows the Zoom plugin's troubleshooting guide for SDK v6.7.2.26830 in `anthropics/knowledge-work-plugins`.

| Code | Breakout room error | Phone error |
|---|---|---|
| 0 | `BOControllerError_NULL_POINTER` | `PhoneFailedReason_None` |
| 1 | `BOControllerError_WRONG_CURRENT_STATUS` | `PhoneFailedReason_Busy` |
| 2 | `BOControllerError_TOKEN_NOT_READY` | `PhoneFailedReason_Not_Available` |
| 3 | `BOControllerError_NO_PRIVILEGE` | `PhoneFailedReason_User_Hangup` |
| 4 | `BOControllerError_BO_LIST_IS_UPLOADING` | `PhoneFailedReason_Other_Fail` |
| 5 | `BOControllerError_UPLOAD_FAIL` | `PhoneFailedReason_No_Answer` |
| 6 | `BOControllerError_NO_ONE_HAS_BEEN_ASSIGNED` | `PhoneFailedReason_Block_No_Host` |
| 7 | not listed | `PhoneFailedReason_Block_High_Rate` |
| 8 | not listed | `PhoneFailedReason_Block_Too_Frequent` |
| 100 | `BOControllerError_UNKNOWN` | not listed |

Zero means different things in the two families. For phone calls it is only the initial status, while for breakout rooms it is a real failure: the BO controller is null because the SDK is not initialized.

The catch-all codes also sit in different places. Breakout rooms report an unknown error as 100, and the phone family reports "Other failure" as 4.

Among the breakout room codes, 4 means the BO list is still uploading, 5 means that the upload failed, and 6 means no user has been assigned to a BO. On the phone side, 1 means the telephone service is busy and 2 means it is not available. The last three phone codes are blocks: 6 is a call-out blocked before the host joins, 7 is a block due to high cost, and 8 is a block due to high frequency.